**From seconds to hours: how long a TRES Finance export runs**

Minutes to hours is a possible wait for a TRES Finance report that covers many assets, spans a wide date range or belongs to a large org, whereas a small report is ready in seconds. A user should hear about this near the start rather than partway through polling. Both the estimate and the instruction to set expectations early appear in the `tres-report-create` skill of the TRES Finance plugin for Claude Code.